**Q: We've customized our Request Tracker setup heavily over the years. My understanding is that Claude's RT plugin can deal with custom fields when it opens or edits a ticket. Do I have that right?**

Yes. When creating and updating tickets, the RT (Request Tracker) plugin for Claude supports custom fields, and it supports three other things too: custom roles, links, and date fields. The plugin's Claude marketplace listing gives all four in one phrase: "creating and updating tickets (including custom fields, custom roles, links, and date fields)". The plugin is an MCP (Model Context Protocol) server that works against a live RT instance via the REST2 API, and its tool list includes `create_ticket` and `update_ticket`.